Suppose Claude produced a chart file with the code execution tool and your Go program needs its ID. First confirm which variant the result holds, because the payload is a union and may carry an error code instead. In the Anthropic Go SDK, for a `BashCodeExecutionToolResultBlock` called `b`, that check is on `b.Content.Type`; the written files are then listed in `b.Content.Content`, one `FileID` per file.

```go
if b.Content.Type == "bash_code_execution_result" {
    for _, f := range b.Content.Content {
        fmt.Println("file:", f.FileID)
    }
}
```